**Counting affected sessions and finding the host after a failed SSH check**

Adding up collector events can overstate how many Claude Desktop Code sessions over SSH failed a sandbox or policy check, since the same session may report repeatedly. The host is a second gap: it isn't named in the events, so the admin has to look at the user attribution attributes and ask that person which machine the session used. For an accurate total, tally the unique IDs that Claude Desktop assigns to sessions. Both `desktop_ssh_policy_check_failed` and `desktop_ssh_sandbox_check_failed` carry that ID as `session_id`.